**Q: Which parts of my medical past can I ask about through Flexpa in Claude?**

Flexpa's listing in the Claude marketplace groups these under clinical history. With the connector, you can ask about:

- your conditions
- your medications and prescriptions
- your allergies
- your immunizations
- your procedures
- your visits
- your care plans
- your care team

Questions are asked in plain language once you have authorized Flexpa to retrieve your health record. You might ask which immunizations appear in your record, which allergies are listed, or who is on your care team. Flexpa describes the connector as a way to review your own records. It is not a clinical decision-making tool, and it does not provide medical advice.